`claude_code_review_promo_enrolled` is an activity type in the Claude Compliance API feed (`GET /v1/compliance/activities`). It records that an organization admin enrolled the organization in a Claude Code Review promotion, such as by claiming promotional credits. The required string `promo_id` identifies the promotion. The optional `expires_at`, in date-time format, gives the moment when the organization's promotional access or credits expire.